Financial institutions can assemble teams of AI agents where every member contributes its own specific expertise, with the specialists orchestrated into a collaborative network. According to Anthropic's financial services guide to building autonomous AI agents, this kind of orchestration is where the true power of Model Context Protocol (MCP) appears. MCP is the open framework Anthropic developed to link agents with outside tools, applications and data sources.